How much competition does a research problem face, and how general or specific is it? Which methodological advances are relevant, and do other fields offer analogous systems or approaches? A scientist refining a project idea with Anthropic's Bio-Research plugin has Claude directed to investigate those four points in the literature. The plugin's scientific-problem-selection skill, in its Intuition Pumps workflow for generating ideas, names PubMed as the tool Claude should use for them.